**The tool-use loop in a Rust MCP client**

The Model Context Protocol (MCP) tutorial "Build an MCP client" (docs version 2026-07-28) includes a Rust client built on the rmcp crate. The client's `process_query` method answers one user query, which may take several exchanges with Claude.

The method begins by sending the query to Claude along with the tools that the MCP server advertises. Claude's reply is a list of content blocks. Two kinds matter here: `text` blocks, which hold prose, and `tool_use` blocks, which ask for a tool to be run. Each pass of the loop saves the text and gathers the tool requests. A reply with no `tool_use` block ends the loop, and the text collected so far is returned as the answer.

When requests are present, the client calls each tool through the MCP session and produces one `tool_result` block for each `tool_use` block. The pairing holds even for calls that fail. The history then grows by two messages before the next request:

```rust
messages.push(Message::assistant(content));
messages.push(Message::user(tool_results));

content = self.request_model(&messages).await?;
```

The assistant message contains Claude's blocks exactly as they arrived, and all results from that round share a single user message. The `request_model` helper supports this by returning the reply's blocks untouched, and it includes the tool list in every request so that Claude can continue calling tools in later turns.

The loop is written as `for _ in 0..MAX_TOOL_TURNS`, so it runs a bounded number of rounds. If the limit is reached, the client keeps the text of the final reply. Any tools requested in that reply are not run, and in that case the output gains the note `[Stopped after {MAX_TOOL_TURNS} tool-use turns]`, with the constant's value filled in.